**Context editing, compaction, prune: shared limits**

Context editing and compaction run server-side on the Claude API, while a prune is done client-side at natural boundaries in the work. All three target bulky results that accumulate over a long agent loop. None pays off if the loop is short or the cleared content is still needed. Every edit breaks the prompt cache from that point onward. A client-side edit of earlier turns also invalidates later thinking on models that run the preserved-thinking check, so the prune must be gated on those models.